A legal operations manager setting up tools for her department asks a practical question: when a lawyer requests a questioning plan for a witness, where does the knowledge of the case come from, and what will the result contain?

In the litigation-legal plugin of Anthropic's claude-for-legal repository, the deposition-prep skill spells out the steps. It tells Claude to load the case theory and key facts from this file first:

```
~/.claude/plugins/config/claude-for-legal/litigation-legal/CLAUDE.md
```

Next, Claude is to pull documents from the eDiscovery platform, taking both those the witness authored and those that mention the witness. It then builds an outline in four parts: background, key documents, topics tied to the case theory, and impeachment material. The manager therefore has two inputs to look after, the configuration file and the eDiscovery platform.